A platform engineer plans to run legal agents behind her company's own workflow system. She has browsed the individual plugin folders and still has not found the deployable agent setups or the helper programs.

Those live elsewhere in the `anthropics/claude-for-legal` repository. The Claude Managed Agents cookbooks are in `managed-agent-cookbooks/<name>/`, each with an `agent.yaml`, a `subagents/` directory and `steering-examples.json`. The helper programs are in `scripts/`, which holds five files:

- `validate.py`
- `lint-tool-scope.py`
- `orchestrate.py`
- `deploy-managed-agent.sh`
- `test-cookbooks.sh`

Two other top-level directories sit outside the first-party plugins as well. Vendor-maintained plugins, namely CoCounsel, go in `external_plugins/<vendor>/`. Shared templates, the company-profile and dashboard ones, are kept in `references/`.